# Before You Edit Anything: Four Preparation Steps for Claude Opus 5.6

These steps come ahead of any code change when an application moves from Claude Opus 5.5 to Claude Opus 5.6.

**Step 1: Confirm how your platform names the model.** If you reach Claude through a cloud platform, look up that platform's model ID and setup before anything else.

**Step 2: Settle data retention.** Claude Opus 5.6 requires 30-day data retention. The one exemption covers organizations that are eligible to use the model with zero data retention (ZDR). Claude Opus 5.5 has no such requirement, so a working Claude Opus 5.5 deployment tells you nothing about whether you meet it. If your organization uses Legacy ZDR or a cloud platform, find out whether you need to turn retention on before you switch.

A request that misses the requirement fails differently depending on where it is sent:

| Platform | Result |
|---|---|
| Claude API | 400 error |
| Claude Models on Google Cloud (Google managed) | 403 error until data sharing is turned on |

**Step 3: Ask Claude for a read-only report.** This command has Claude check what would break in the move, and its last sentence tells Claude to leave your code unchanged:

```text
/claude-api list what breaks moving to claude-opus-5-6. Don’t edit code.
```

**Step 4: Mark what can stay.** Your thinking, effort, and tool choice settings can remain in the request as written, because Claude Opus 5.6 accepts the same ones as Claude Opus 5.5. Claude Opus 5.6 is built for long-running agentic coding and knowledge work, and code for those workloads needs no rewrite of these three settings to be accepted.